The checkable-artifact exception is a documented reason to preflight a multi-model topology, meaning a team of models, in an eval-driven Claude cost search. It holds when the task produces a visible artifact that can be checked. The reasoning rests on what carries over from one model to another: verification transfers, and capability does not. The exception earns a preflight only, and the team still has to beat the best single-model results across effort levels.